**When Claude runs `curl` in one of our channels, what actually decides whether the request goes out?**

In Claude Tag, that request passes through Agent Proxy, which is Claude Tag's network layer. Agent Proxy applies domain entries, the allow and block rules for hosts that you add to a Claude Tag Bundle.

Say Claude uses `curl` in your support channel to check `status.example.com`. An allow entry that matches the request lets it proceed, and a block entry that matches it causes a refusal. Overlapping matches are settled by an order of precedence, and a request with no match generally falls to the network access setting of the channel's environment. Entries can be managed with the Claude Tag API (beta, Claude Enterprise organizations only).